The `catalyst-calendar` skill, part of the equity-research plugin in Anthropic's anthropics/financial-services repository, includes macro events among the catalysts it gathers. Four kinds are listed: Fed meetings (FOMC dates); jobs report, CPI and GDP releases; central bank decisions, with the ECB and BOJ given as examples; and geopolitical events with market impact. Macro events stand alongside earnings and financial, corporate and industry events as a category.